A maintainer of an open-source chatbot library adds a convenience: when the Claude API rejects a conversation because earlier history changed, the library repairs the request, retries, and returns the answer as if nothing happened.

The rejection comes from the prefix check on Claude models with preserved thinking. If the system prompt, tools, or an earlier message differs from what was sent before, the thinking after that point can become invalid and the request can get a 400 error.

A recovery like this needs to be announced. The library fixed only the request it sent onward, while the application's own history still holds the change that caused the failure. Any library, proxy, or gateway that recovers from the prefix check's 400 error on a caller's behalf should say so to that caller. The maintainer's retry path therefore needs to report the recovery along with the answer.